The manager of a pet grooming salon sometimes wants to keep a copy of her weekly summary or share it with staff, but she hates being asked repeatedly. After presenting its one-page pulse, the business-pulse skill in Anthropic's small-business plugin makes each offer once. The first is "Want me to save this as a file?", which uses the Files connector if available and means a copy in her drive, not a second HTML download beside the artifact. The second is "Should I post this to your Slack?", and the post happens only if Slack is connected and she confirms, because Slack write requires explicit approval. If she says yes, Claude does it. If she says no or doesn't respond, Claude moves on and does not ask again.